**Inherited agent has no `advisor` key. How do I get rid of its advisor?**

*The previous team's Claude Managed Agents config says `"type": "coordinator"` in `multiagent`, and it clearly consults an advisor.*

On the older `coordinator` type the advisor isn't a separate member; it is one of the entries in the block's `agents` list. To remove it, update the agent with its `multiagent` block again, still of type `coordinator`, containing every entry except the advisor's. If the advisor was the only entry in the list, send this instead:

```json
"multiagent": null
```

Avoid the newer form, `{"type": "multiagent_20261001", "advisor": {"type": "disabled"}}`, for this agent. It changes the type, which discards the `agents` list and leaves `subagents` and `workflows` at their defaults, which are on. Managed Agents is in beta.